# Design note: what a permission policy may widen and narrow

Permission policies let an administrator of Claude Desktop 3P give one group settings that differ from the organization-wide ones in the Enterprise Admin Console. They become usable after the **Connection** page is saved. A policy is created under **Organization settings > People > Permission policies** with **Add permission policy**, and it should contain only the settings that differ. The limit is one policy per group, and groups synced from the identity provider count like any other.

Several lists can only be tightened by a policy:

* **Model list**: it can be reduced for the group but not extended. A policy that carries its own inference connection is different, since it comes with its own model list.
* **Managed MCP servers**: the group's set can be a subset of the organization-wide list, never larger.
* **Disabled models**: more models can be turned off, but no organization-wide entry can be lifted. That list covers policies with their own connection too, and it blocks a model only when an entry matches the model's ID, so each model meant to be off needs checking.

Plugin marketplaces go in both directions. Through **Edit** next to **Plugin marketplaces**, a policy can supplement or replace the organization-wide list. A fresh list begins empty with **Also include the organization’s marketplaces** selected, which gives the group both sets, including marketplaces added organization-wide afterwards.

A user in several groups can have several policies. Policies rank in the order they appear on the page, and dragging one changes its rank. Most settings come from the highest-ranked policy that sets them, or otherwise from the organization-wide settings.